A `BetaOrganizationInvite`, the object returned by the Claude API's beta Create Invite endpoint (`POST /v1/organizations/invites`), carries three time fields. `invited_at` is an RFC 3339 datetime string for when the invite was created, and `expires_at` is one for when it expires. `accepted_at` is an RFC 3339 datetime string for when the invite was accepted, or null.

```json
{
  "invited_at": "2024-10-30T23:58:27.427722Z",
  "expires_at": "2024-11-20T23:58:27.427722Z"
}
```